AI fluency, as the Claude Academy course "AI Fluency: Framework and Foundations" describes it, develops through intentional practice of four core competencies: Delegation, Description, Discernment, and Diligence. It does not come through overnight mastery. The course treats each interaction with AI as an opportunity for a person to refine these skills and deepen their understanding.